**How DPoP works once enabled in the MCP Inspector**

DPoP, the experimental sender-constrained token option in the MCP Inspector, makes the Inspector generate one ES256 key per server and sign a DPoP proof on every token request. If the authorization server answers with `token_type: DPoP`, the Inspector presents the token under the `DPoP` scheme and attaches a fresh proof to every request it sends to the MCP server. A `use_dpop_nonce` challenge is answered once. An authorization server that ignores the proof and returns Bearer tokens is unaffected.